Claude for Google Workspace, the beta sidebar in Google Docs, Sheets, and Slides, gives its best results when the prompt describes the outcome and leaves the steps to Claude. "Rewrite the executive summary so it leads with the recommendation and fits in one paragraph" is a prompt of that kind. To aim Claude at one part of the file, select the text, the cells, or the slide before sending the message.